For messaging work from a Claude chat, ten options are named in three groups: Gmail, Outlook and Mailchimp; Slack, Teams, Telegram and Discord; and Twilio, SMS and WhatsApp. For finance and operations work, six are named: Jobber, Square, Shopify, Stripe, Xero and QuickBooks Online. Both sets come from the Claude marketplace listing for the Zapier connector.